**Checking for open workflow runs on a Docker Compose host**

You may want to know which agent-written scripts are still open as background runs on a self-hosted Claude Managed Agents server deployed with Docker Compose. These are the workflow runs of dynamic workflows, a beta feature. Change to the directory containing `docker-compose.yml`, then execute the following, which ends in the `runs` command of `cma-server sched`:

```bash
docker compose exec cma-server sh -ec '
  case "$(uname -m)" in x86_64) plat=linux_amd64 ;; aarch64) plat=linux_arm64 ;; esac
  exec "/opt/cma-server/bin/$plat/cma-server" sched -config /etc/cma-server/config.yaml runs'
```